Marketers who want to see how Anthropic's own marketing team uses Claude Cowork in its weekly work can watch two of its members demonstrate the workflows they run each week. Annabel Custer (Campaign Operations) and Ian Chan (Marketing Operations & Analytics) are the presenters, and their on-demand webinar is titled "Claude for Marketing Ops and Analytics".